**I'm fairly new to agent tooling and work on a small team with a couple of outside collaborators. Is Emem just a personal notebook for one agent, or does it do anything for groups or for several agents working together?**

It goes beyond a single user and a single agent, going by its listing in the Claude marketplace. Emem names three capabilities that apply here. First, you can share sources with your organisation and with partners, which would cover both your team and your outside collaborators. Second, you can hand work between agents. Third, you can watch places for change, which fits the plugin's description of itself as memory "grounded in the physical world."

The listing sets these beside its private features: notes, files and observations are kept private to your account.